Costs that vary with usage patterns set Claude Code apart from fixed subscription tools, says the Claude Code ROI guide in anthropics/claude-code-monitoring-guide. Understanding that variation means looking at the code a user supplies for analysis (input tokens), the code Claude produces (output tokens), and the model type, because models are not all priced alike. The telemetry metric that offers this breakdown is `claude_code.token.usage`.